Proofreading a board game publisher's forty rulebook files usually takes around twenty minutes when the job is divided among many agents. The developer doesn't want a job that goes wrong to stay alive until the next day, so she has started sketching a watchdog timer.

A sentence in the system prompt covers this. In Claude Managed Agents (beta), a workflow run is a multi-agent job that the agent plans and starts, and its lifetime is 24 hours by default. The agent can set a shorter lifetime when the system prompt asks for one:

```text
Give the run a one-hour time limit.
```

The figure should be a few times longer than the work is expected to take, and under 24 hours. One hour suits a twenty-minute job, whereas a limit of twenty-five minutes would fall short of that margin.